While fact-checking a colleague's draft, a technology reporter in Dublin stops at a sentence claiming that Anthropic's European audience was "close to 45 million" in late 2025. He needs to know what the company itself reported before the piece goes out.

Anthropic's statement contradicts the draft. For the six-month period ending 31 October 2025, Anthropic calculated its average monthly active recipients in the EU, the measure it publishes for its online services under Article 24(2) of the DSA. It concluded that the number fell well below the 45 million threshold set out in Article 33(1) of the DSA. The reporter can confirm this on the Claude Help Center page "Designated Point of Contact for Users in the EU". His corrected sentence should say "well below 45 million" and keep the period attached, since the conclusion covered the six months ending 31 October 2025.